Longer evaluation cycles, stricter governance requirements and higher bars for proof of value typically make large organizations cautious adopters, so their confidence in AI agents suggests results at scale rather than only in pilots. Their adoption also pushes vendors to invest in security, compliance and integration capabilities, which eventually benefit organizations of every size. Both arguments are made by the 2026 State of AI Agents Report on claude.com, which uses them to explain why it treats enterprise optimism about agents as a significant signal.